A legal team's own playbook, not a built-in list, decides what counts as acceptable when Claude reviews a vendor's AI terms. For each term, the team records a standard position, an acceptable fallback and an automatic no in `~/.claude/plugins/config/claude-for-legal/ai-governance-legal/CLAUDE.md`, under `## Vendor AI governance`. Claude is told to pull the vendor's actual wording from the contract and measure it against those entries. This is how vendor-ai-review works, a skill in the ai-governance-legal plugin of Anthropic's claude-for-legal repository.